**Where a slash command's documentation should live**

A Claude Code slash command is easier to use, to maintain and to distribute when it is documented well, and that documentation is immediately accessible to users and maintainers when it is embedded in the command file. Both claims come from Anthropic's guidance on making commands self-documenting and maintainable. The guidance is the file `plugins/plugin-dev/skills/command-development/references/documentation-patterns.md` in the anthropics/claude-plugins-official repository on GitHub, a reference belonging to the plugin-dev plugin's command-development skill.